## Allowing only http(s) pages on listed hosts

An address such as `' file:'` can fool a check, because browsers and `trim()` discard whitespace and control characters. A host allowlist therefore rejects those characters first, assumes `https://` for schemeless input, and lets a failing `new URL()` count as refusal. It throws `ToolError` unless the protocol is `http:` or `https:` and the host is listed or is a subdomain of one. That is the example `BetaURLPolicy` for the Anthropic TypeScript SDK's beta browser toolset. It falls short of production: bare `localhost:3000` is taken for a scheme and blocked, and real policies need browser-accurate parsing and coverage of alternate host and IP spellings.

```ts
import { ToolError, type BetaURLPolicy } from '@anthropic-ai/sdk/helpers/beta/toolsets';

const hosts = ['example.com', 'iana.org'];
const urlPolicy: BetaURLPolicy = (_ctx, url) => {
  if (/[\s\x00-\x1f\x7f]/.test(url)) {
    throw new ToolError('blocked: the address contains whitespace or a control character');
  }
  const withScheme = /^[a-z][a-z0-9+.-]*:/i.test(url) ? url : `https://${url}`;
  const { protocol, hostname: host } = new URL(withScheme); // a parse error throws, which also refuses
  const onAllowedHost = hosts.some((h) => host === h || host.endsWith('.' + h));
  if (!['http:', 'https:'].includes(protocol) || !onAllowedHost) {
    throw new ToolError(`blocked: ${url} is not on an allowed host`);
  }
};
```